**Q: Auto mode by default is only for the newer models, isn't it? Our developers use Claude Opus 4.6 and Sonnet 4.6 in Claude Desktop's Code sessions.**

That was true before, but it changed. For third-party (3P) deployments, Claude Desktop v20.24353.0 (2027-01-05) made new Code sessions on Claude Opus 4.6 and Claude Sonnet 4.6 start in Auto mode, as they do on newer models. The exception is when the user or a setting has chosen another mode.

If you don't want Auto mode, set `autoModeEnabled` to `false`. That setting turns Auto mode off for all models, not only for these two.